To override a rate limit for a workspace through the Claude API, a caller has to say which workspace is meant and which of the organization's rate-limit entries the overrides are for. The workspace's ID goes into the URL as `workspace_id`. The organization entry's `id` goes in as `rate_limit_id`. These two strings are the path parameters of Set Workspace Rate Limits, the beta organization call at `POST /v1/organizations/workspaces/{workspace_id}/rate_limits/{rate_limit_id}`.